**The job ended, but no summary appeared**

A grant-review portal waits for its agent to post a summary once a big background evaluation ends. After a user interrupted the session, the job ended and the chat stayed silent.

In Claude Managed Agents (beta), the session's agent normally gets a turn to read how a workflow run (an execution of its multi-agent program) ended. The timing depends on the session:

- At the budget, or while the primary thread waits on your client, the turn comes later.
- After an interrupt, it might not come. Send a `user.message`, or read `result` on `workflow_run.status_ended` yourself.
- After an archive or termination, it doesn't come.

With async tools, the agent can read how a run ended while a call waits on your client. For the portal's interrupt case, sending a `user.message` that asks for the summary is the direct fix.